Submit, wait, collect: asynchronous work on the Claude API's Message Batches API follows that order, and the Anthropic Python SDK has one call for each stage. Handing over the work is done with `client.messages.batches.create(requests=[...])`. Waiting means polling, which is checking again and again with `client.messages.batches.retrieve(batch_id)` until the batch has ended. Collecting comes last, through `client.messages.batches.results(batch_id)`. The `batch_id` in the second and third stages is the `id` of the batch that the first stage returned.